**Where 3,000 reasoning tokens go on the next turn**

Take a Claude API request in which Claude Opus 5.5 receives a 2,000-token prompt, reasons for 3,000 tokens and writes a 500-token answer. On the following turn, those 3,000 tokens come back as input alongside the prompt and the answer. Reasoning of this kind takes up part of the context window, so a long conversation needs room for it. The result for Claude Opus 5.5 shouldn't be assumed for another model, because each Claude model has its own behavior for keeping earlier reasoning. The units that are kept or dropped are thinking blocks, produced by the thinking feature.